Suppose a folder under your home directory is named `.env`, and commands in the Claude Code sandbox can't read the files inside it. A read-deny pattern such as `~/**/.env` explains this, because a wildcard that matches a directory extends the block to that directory's contents. The pattern to look for is a wildcard entry in the `sandbox.filesystem.denyRead` setting.